A freelance designer uses Claude Fable 5.1 on his own consumer plan and also through a client's commercial plan. Curious about what Anthropic does with what he types and what the model writes back, he has been piecing together answers from forum posts.

Anthropic's Privacy Center is the place to look. It describes how Anthropic uses inputs, outputs, and other information, and Anthropic points there for the use of data retained from Covered Models. These are the Claude models designated for additional safeguards, and Claude Fable 5.1 is among them.

The Privacy Center has separate collections by plan type:

- Commercial Customers: https://privacy.claude.com/en/collections/10663361-commercial-customers
- Consumers: https://privacy.claude.com/en/collections/10663362-consumers

He should read the Consumers collection for his own plan and the Commercial Customers collection for work done through the client's plan.